The platform lead at a car-insurance quoting company is listing which outbound rules to rewrite for Claude API version `2026-10-21`. She has heard that Anthropic's SDKs now send keys as `Authorization: Bearer <key>`, and two of her services use the Foundry and Bedrock clients.

The key header of those services does not move to `Authorization` in this upgrade. Foundry clients send their key as `X-Api-Key`: Python `AnthropicFoundry`, TypeScript `@anthropic-ai/foundry-sdk`, C# `AnthropicFoundryApiKeyCredentials`, Go `foundry.ClientConfig` (or `ANTHROPIC_FOUNDRY_API_KEY`), Java `FoundryBackend`, PHP `Anthropic\Foundry\Client`, and Ruby `Anthropic::FoundryClient`. A rule rewritten to expect `Authorization` would miss their key.

The Bedrock clients were on bearer tokens before the upgrade: Python `AnthropicBedrockMantle`, TypeScript `@anthropic-ai/bedrock-sdk`, C# `MantleAwsClientOptions`, Go `bedrock.MantleClientConfig`, Java `BedrockBackend` and `BedrockMantleBackend`, PHP `Anthropic\Bedrock\MantleClient`, and Ruby `Anthropic::BedrockMantleClient`. Her rewrites belong with the standard clients and with the AWS clients other than Java's `AwsBackend`, which already sent a bearer token.